An engineering manager wants Claude to investigate alerts in his team's incident channel, but he first has to tell his staff how much of their time the setup will take and what the steps are.

Anthropic's On-Call Kit gives him a worked case in its fictional web-shop example, which runs through five phases:

- Phase 0, Discover (about 10 minutes)
- Phase 1, Mine (about 40 minutes)
- Phase 2, Interview (about 20 minutes)
- Phase 3, Validate (about 30 minutes)
- Phase 4, Install

The example puts total human time across all five phases at about 2 hours. That figure belongs to a made-up run at a made-up shop with 41 resolved incidents over 60 days of history. Calendar time ran longer there, because Phase 4 started the alert-watch routine in shadow mode for two weeks.